**Bad and good practice compared: four gotchas from the build-connector skill**

The build-connector skill in Anthropic's Small Business plugin teaches Claude how to connect a business owner's tools by pairing a bad approach with a good one. Four of those pairs concern what Claude asks for and what it tells the owner.

| Moment | Bad | Good |
|---|---|---|
| Signing in | "What's your ServiceTrade login? I'll set up the connection." | Ask for a read-only API token added through the connector settings |
| Describing reach | Connect first and mention scope only if asked | Say what the connector will see and do before it is created |
| Choosing permissions | Take full access because it is simpler | Request the narrow scope the job needs, stated in plain terms up front |
| Handing over | "All set — ServiceTrade is connected." | Explain how the connection can break |

Each pair rests on a stated reason. The login request is the one the skill calls its most serious failure: a password does not belong in a conversation, and it usually carries much broader access than the integration calls for.

Describing reach is a matter of consent. An owner cannot give a meaningful yes to a connector whose visibility and powers are unknown to them.

Narrow permissions limit harm. When a connector can write to the system of record, it can do damage that the owner cannot undo and may never notice, so read-only access is preferred when reading is all the job involves.

The handover rule exists because a custom connector differs from a first-party integration. An owner who assumes first-party reliability will not look into data that has quietly gone stale, so the skill has Claude name likely breakages, such as a token that expires or a vendor that changes its API with no warning.